`kubectl logs` on the migration job shows the migration log during a Kubernetes redeploy of an old self-hosted Claude Managed Agents release. `$server` is the name of the server's Deployment:

```bash
kubectl -n cma-server logs job/$server-migrate
```

It has to be run while the server chart's `helm upgrade` is still waiting, because the log of a failed migration disappears. Missing it means repeating that `helm upgrade`. The number after `binary:` identifies the log: the old release's number is the right one, and the new release's number means running the command again.